Heavy and Resource-Intensive are the two most tightly throttled endpoint categories of Zoom's main REST API. The rate limiting guide in the Zoom plugin for Claude lists Heavy at 1/sec and 1,000/day on Free, 10/sec on Pro and 40/sec on Business+ (Business, Education, Enterprise and Partners). It lists Resource-Intensive at 10/min and 30,000/day on Free, 10/min on Pro and 20/min on Business+. On the paid tiers the two categories share a combined daily limit: 30,000/day on Pro and 60,000/day on Business+.